The `data.type` field of a Managed Agents webhook payload names the event, and its values form their own namespace, separate from the event types on the SSE stream (the event stream a client holds open). The spellings are close but differ. Webhooks use `session.status_idled` and `session.outcome_evaluation_ended`, while SSE uses `session.status_idle` and `span.outcome_evaluation_end`. Webhook handlers must not reuse SSE constants. This Python SDK fragment matches the webhook name on an `event` returned by `client.beta.webhooks.unwrap()`:

```python
data = event.data
match data.type:
    case "session.status_idled":
        session = client.beta.sessions.retrieve(data.session_id)
```